A freight brokerage runs its dispatcher chat through Claude Models on Google Cloud and is considering an agent for carrier research. Its architect hunts for a setting that turns mid-stream safety stops on or off, and wonders whether changing models or clouds would avoid them.

These stops are streaming refusals, and they are always on, for all models, in both the Messages API and Managed Agents.

| API | Status | Platforms |
| --- | --- | --- |
| Messages API | Available | Claude API, Claude Platform on AWS, Amazon Bedrock, Amazon Bedrock (bedrock-runtime), Claude Models on Google Cloud (Anthropic managed and Google managed), Microsoft Foundry |
| Managed Agents | Beta | Claude API, Claude Platform on AWS |

The dispatcher chat needs a check for `stop_reason` `"refusal"` on any of these platforms. An agent on Managed Agents needs its own check, for `"refusal"` in `stop_reason.type` or `stop_details.type` on `session.status_idle`.